An operations manager at a publishing house gave her editors AI agents and expected a transformation. Months later, the same meetings and approval chains remain, and drafts simply arrive sooner. She asks what she is missing.

Jaime DeLanghe, Chief Product Officer at Slack, spoke to this in Anthropic's article "Turning conversation into knowledge: how Slack builds human-agent teams." Her biggest piece of advice for organizations trying to implement human-agent teams, where people and AI agents work together, was to reimagine every workflow. In her words: "We're going to have to figure out how to change the ways that we're working, not just do more of the same kind of work faster. And that is going to be a team sport."

For the manager, that means looking again at each workflow itself instead of only its speed, and doing it together with her editors rather than alone.